**Reusing colors, fonts and components across Claude decks and designs**

A team that wants each new deck or design from Claude to carry the same colors, fonts, and components can record those choices a single time and have Claude apply them to new work. The starting point for doing this is the Design systems artifact template, which appears among the templates that Team and Enterprise admins control in their organization's Artifacts settings.